`match.subject_prefix` and `match.audience` are the two fields a federation rule in Claude API Workload Identity Federation (WIF) uses to recognize a Kubernetes workload. The first is checked against the `sub` claim of the pod's projected service account token. The second should repeat the audience configured on that projected token.

```json
"match": {
  "subject_prefix": "system:serviceaccount:inference:inference-worker",
  "audience": "https://api.anthropic.com"
}
```

Write the match as narrowly as the workload permits. Here the full namespace and service account name are both spelled out.